**Q: My understanding is that once nCino Mortgage Admin MCP is added to Claude, Claude can do more in nCino Mortgage than my own account allows. Is that right?**

No. According to the plugin's Claude marketplace listing, every action taken through nCino Mortgage Admin MCP runs against your existing permissions, so the access that you already have is what governs each request Claude makes. The listing also says that each action is written to the audit trail, which leaves a record of what was done. Both claims are made for "every action," not just for a subset such as the destructive ones.